To prevent CSRF attacks during user authorization, the Zoom plugin's OAuth flows guide has the app generate 16 random bytes as hex with `crypto.randomBytes(16).toString('hex')` and save the result in `req.session.oauthState`. When Zoom redirects back to `/callback`, the returned value is compared with the saved one, and any difference produces a 403 response reading "Invalid state parameter". That value is the OAuth `state` parameter, which the guide lists as required for Zoom User Authorization OAuth.

```javascript
const { code, state } = req.query;

// Verify state to prevent CSRF
if (state !== req.session.oauthState) {
  return res.status(403).send('Invalid state parameter');
}
```